**Procurement question, really: our hardware vendor says neither gVisor nor Kata will work on these Kubernetes nodes. Do we shelve self-hosted Claude Managed Agents, or is there a fallback?**

There is a fallback, and it comes with a real security cost. Self-hosted Claude Managed Agents can run its sandboxes under `runc`, the standard container runtime, on nodes that can run neither gVisor nor Kata. Anthropic recommends one of those two sandboxed runtimes whenever your nodes support it. Under `runc`, the commands that agents run share the node's kernel, so a flaw in that kernel can give an agent control of the node and of every pod on it. The `runc` route also requires a cluster outside Google Kubernetes Engine (GKE) and nodes that run sandboxes and nothing else.